**`left_click`, `right_click`, `middle_click`, `double_click` and `triple_click`**

`left_click`, `right_click`, `middle_click`, `double_click` and `triple_click` are the five click actions in the Claude Messages API browser toolset. Each acts at a viewport coordinate or on an element identified by reference. The first three are named for their mouse button. `double_click` performs a double left-click, and `triple_click` performs a triple left-click, which typically selects a line or paragraph.